**I'm building a little notes panel for our Zoom Contact Center agents, and they jump between engagements all day. How should I set it up so the right notes go with the right one?**

Key the notes by engagement. The agent notes app scenario in the Zoom plugin's contact-center skill (a partner-built plugin in Anthropic's knowledge-work-plugins repository) has this goal: the agent writes notes that follow engagement context switching, meaning the agent's move from one engagement to another. Its setup takes three steps. First, call `config` on the Zoom Apps SDK with engagement capabilities. Second, load both `getEngagementContext` and `getEngagementStatus`. Third, store the notes by `engagementId`, the engagement's identifier, so each note belongs to one engagement.